**Root hash failures reported by `axt-verify`**

`axt-verify` checks Access Transparency events against the transparency log (beta) and exits `1` when an event's inclusion proof, the hashes tying it to the log, does not reproduce the signed root hash. A release unable to rebuild a leaf version (the format of a log entry) flags every event of that version. If all new events fail together and your release is outdated, copy the state file, keep that copy with the output, and run the newest release against the original `--state` file. Failures that start on the newest release, or that survive the upgrade, are a security finding.

```bash
go install github.com/anthropics/axt-verify/cmd/axt-verify@latest
```